The following object passes the Claude API's checks for structured outputs, yet Claude has exactly one possible value for it, `{}`:

```json
{
  "type": "object",
  "properties": {},
  "additionalProperties": false
}
```

Omitting `properties` entirely has the same outcome. Keys reach the response only when they are listed, whether under `properties` or as fields of the class or schema handed to the SDK. The cause is `additionalProperties`, which structured outputs require to be `false` on objects.